**Worked Example: A Seller's Day with Store Manager for Horoshop by MakeBox**

This example follows an imagined seller through one day with Store Manager for Horoshop by MakeBox, a Claude marketplace plugin, using the capabilities that its listing describes for a Horoshop (Хорошоп) online store.

**Morning.** The seller opens the chat for a review of the day. That task falls to makebox-horoshop-manager, the component described as running a seller's own store from chat. It also processes orders and tracking numbers, keeps prices, stock and the catalog in order, and prepares sales and purchase lists.

**Late morning.** With a bank statement in hand, the seller writes "звір оплати" ("check payments" is another listed trigger). The check-payments skill compares the statement with unpaid orders. The confirmed orders are marked as paid after the seller approves. A list of payments from the seller would serve in place of the statement.

**Afternoon.** A supplier's price list arrives, and the seller writes "update prices from this file". The import-price-list skill compares it with the catalog and, after approval, updates prices, stock and new products. It accepts a spreadsheet or a pasted table as well.

**Evening.** The seller asks "що закінчується", or "what to reorder". The control-stock skill examines recent orders and current stock, finds what is running out, sold out or not selling, and prepares a purchase list.

The plugin's full stated scope is wider than this day: orders, statuses, payments and tracking numbers (ТТН); products, prices, discounts, sales and stock; price list import; sales reports; catalog audit; and product descriptions with SEO in Ukrainian and Russian.